The `usage_tier` scope type and a `workspace_id` filter were added to list spend limits in version 2.0.0 of the Anthropic Python SDK, released on 2026-10-21. Six days earlier, version 1.15.0 (2026-10-15) had begun returning a Console organization's usage-tier spend cap as a spend limit. That limit is returned as read-only.